Finding a plugin for runaway token use

Marta runs operations at a small logistics firm. Over several months her team has added skills, scheduled tasks, plugins and MCP connectors to their Claude setup, and she now wants to know where all the tokens are going and how to spend fewer of them.

The Claude marketplace lists a plugin for this job, called Token Efficiency Audit. According to its listing, it audits and optimizes token usage across skills, scheduled tasks, plugins and MCP connectors. Those four areas match the parts of the setup that Marta's team has built up, so one plugin covers all of them.

To get it, she opens its page at https://claude.com/marketplace/plugins/token-efficiency-audit and selects "Add to Claude", which opens in a new tab.